**Reasons for a 404 when reading a Claude Tag Bundle Target**

A 404 on a request for a single Claude Tag Bundle Target, the record of a Bundle's attachment to a Slack channel or workspace, has two documented causes. In one, the Bundle Target has been detached. In the other, the `target_id` in the path identifies another Bundle's Bundle Target, one that does not belong to the Bundle named by `bundle_id`.

```
GET /v1/organizations/claude_tag/bundles/{bundle_id}/targets/{target_id}
```

This request, whose job is to fetch one Bundle Target, is Get Bundle Target in Anthropic's beta Organization API.